**Separate workspaces for primary and fallback traffic**

Routing first attempts through one workspace and retries through another defeats the credit that a Claude refusal can offer. On the Claude API and Microsoft Foundry, only the organization and workspace that were refused can redeem it, so the retry has to go back through the original ones. A misrouted retry ends in a 400 error or reports `wrong_workspace` or `wrong_organization`, and `wrong_platform` similarly signals a token issued elsewhere. This rule is the scope of the fallback credit token, part of the beta for retrying refused requests on another model.